Discernment is the skill of judging what the AI returned and feeding that judgment forward, according to Claude Academy's AI Fluency for Small Businesses course. It is a critical evaluation that examines the quality, relevance and bias of the output. It also examines the collaboration between the user and the AI. The purpose of both checks is to make the next prompt sharper than the last.